To make Remote Control available under the unified HIPAA configuration on a Claude Enterprise plan, an Owner enables cloud sessions first and Remote Control second, both in Organization settings > Claude Code. That step follows two earlier ones: letting an hour pass after the configuration is applied, and enabling unified Claude, the combined chat and Cowork experience. Unified Claude needs chat and code execution on, and its switch in Organization settings > Capabilities is named Chat and Cowork unified. Where custom roles are in use, confirm that every role includes the feature being enabled.